**Compacting a conversation from cURL**

A developer calling the Claude API with cURL or other plain HTTP requests will find no direct counterpart to SDK options such as `compaction_control`. Those options belong to client-side compaction (beta), where an SDK `tool_runner` helper requests a summary and swaps it in for the message history. Without an SDK helper, that logic never runs. The feature that fits raw HTTP use is the one handled on Anthropic's servers: server-side compaction.